**`description` versus `system` on a research worker agent: aren't they the same text twice?**

They do different jobs in the Claude Managed Agents (beta) research pattern. The `description` says what the worker is and how to brief it: fast, low-cost, read-only, and best given one well-scoped question. The `system` prompt instructs the worker itself and stays narrow. It says to answer exactly the question given and to report concise findings, with a source URL or file path behind every claim. A Python SDK example, with tools omitted:

```python
worker = client.beta.agents.create(
    name="Web researcher",
    description="Fast, low-cost, read-only researcher. Give it one well-scoped question; it searches, reads, and reports findings with sources.",
    model="claude-haiku-5-5",
    system="Answer exactly the question you are given. Search and read as much as you need, then report concise findings with a source URL or file path for every claim.",
)
```